**Q: Can I stop Claude Code from editing files outside the working directories, whatever permission mode is on?**

Yes, for the file-writing tools. The setting `permissions.blockWritesOutsideWorkingDirectories` makes three Claude Code tools, `Write`, `Edit`, and `NotebookEdit`, refuse paths outside the working directories. The refusal holds in every permission mode, so switching modes doesn't lift it. One exception applies: some of Claude Code's own files are left out of the block.

The key can go in any settings file. That covers `~/.claude/settings.json` (user), `.claude/settings.json` (project), `.claude/settings.local.json` (local), and the managed settings that your organization deploys.